The activity `id` field serves as the deduplication key for the Activity Feed in Anthropic's Compliance API. The feed is at-least-once, so a retry that follows a partial failure can hand back activities the client has already stored. A storage step should therefore skip any activity whose `id` it has seen before, as in this pseudocode, where `page` is one response from `GET /v1/compliance/activities`:

```text
for activity in page.data:
  if activity.id is not already stored:
    store(activity)
```